The history of a text adventure game grows with every move, and its developer resends the whole story to Claude each turn. He has sketched a helper that would walk the message list and shift a marker to the newest block before every Messages API call.

That helper is unnecessary, because automatic caching does the job. It is one of two ways to enable prompt caching, which reuses an already processed prompt prefix. He adds a single `cache_control` field at the top level of the request, written `cache_control={"type": "ephemeral"}` in the Python SDK. The system puts the cache breakpoint, the point where the cached prefix ends, on the last cacheable block and caches everything up to and including it. As the story lengthens, the breakpoint moves forward by itself. Automatic caching is best for multi-turn conversations whose growing history should be cached without manual work.